**Chat messages rejected after the spending limit**

A tutoring app forwards whatever a student types to a long-running agent. Normally messages can be sent at any moment, but after one lengthy homework session every new message fails with a 400 error.

That Claude Managed Agents session has reached its budget cap and is idle with `stop_reason: budget_reached`. In this state it accepts only settle events:

- `user.tool_confirmation`
- `user.tool_result`
- `user.custom_tool_result`
- `user.interrupt`

Anything that starts new work, `user.message` included, gets a 400 whose error names that list. The usual server-side queuing of user messages does not apply at the cap.

The app should hold the student's text when it sees `budget_reached`. To continue, it updates the session's budget to a value above the consumed list cost or removes it with `"budget": null`, then sends the message.